**`betas` default and where the option exists**

`betas` tells the Claude SDKs' client-side refusal fallback middleware (beta) which betas to add to each request that it handles. Left alone, it holds `fallback-credit-2026-07-01`. Python, TypeScript, C#, Java and Ruby expose the option. The Go and PHP SDKs don't expose it, and they send `fallback-credit-2026-07-01` every time, so those two languages offer no middleware setting that changes or removes the beta.